Cowork, the mode of Claude that Anthropic describes as going beyond chat to delegate multi-step work, can be taught how a team works. Anthropic names four means for doing so: global instructions, projects, skills, and plugins. They encode a team's processes so that Claude runs those processes the way the team would. The on-demand webinar "Cowork Workshop: Foundations" covers this as one of its topics.